A homeschooling parent receives a lesson plan from Claude and notices an italic line at the bottom saying that something was missing when it was made. Anthropic's `k12-lesson-plan-creation` skill adds that line when the Learning Commons Knowledge Graph, the connector that supplies academic standards, is not connected. In that case the skill tells Claude to draft from its best knowledge and add a footer whose wording depends on the subject. For English Language Arts it reads: "Generated without the Learning Commons Knowledge Graph. Standards and misconceptions reflect general best practice." For Science it reads: "Generated without the Learning Commons Knowledge Graph. Standards and OpenSciEd alignment reflect general best practice." The Science version names OpenSciEd, the curriculum the skill draws on when the Knowledge Graph is available.